**Q: Which models does the Safety Cases API support? We still run `claude-opus-4-6` next to newer ones.**

`claude-opus-4-6` is supported. The Safety Cases API, a beta part of the Compliance API, lists 20 supported models:

| Family | Model IDs |
| --- | --- |
| Fable | `claude-fable-5-2`, `claude-fable-5-1`, `claude-fable-5` |
| Mythos | `claude-mythos-5-2`, `claude-mythos-5-1`, `claude-mythos-5`, `claude-mythos-preview` |
| Opus | `claude-opus-5-6`, `claude-opus-5-5`, `claude-opus-5`, `claude-opus-4-8`, `claude-opus-4-7`, `claude-opus-4-6`, `claude-opus-4-5-20251101` |
| Sonnet | `claude-sonnet-5-6`, `claude-sonnet-5-5`, `claude-sonnet-5`, `claude-sonnet-4-6` |
| Haiku | `claude-haiku-5-5`, `claude-haiku-4-5-20251001` |

Two of the IDs carry a date suffix, `claude-opus-4-5-20251101` and `claude-haiku-4-5-20251001`, so match those exactly when you compare the list with the models that you use. The API is in beta on the Claude API, Claude Platform on AWS, and Claude Models on Google Cloud (Anthropic managed).